A bakery owner named Lucia asked Claude to draft a plan for rewiring her ovens. She knew the draft needed checking, yet she had no electrical background and could not tell good from bad.

Her position matches a finding in the September 2026 Anthropic Education Report "How people check Claude's work". Surveyed Claude Academy participants (n=95) rated their confidence highest for knowing when to verify (mean 3.9 of 5) and lowest for judging completeness (3.5). The report called this consistent with its findings on barriers to discernment, which concerns the accuracy and relevance of AI outputs: participants broadly knew verification was called for, and the hard part was doing it outside their expertise. The finding applies to that self-reporting sample only.

The report suggests building a panel of experts, so Lucia would ask someone who knows wiring for a second read before relying on the plan.